**Order of work when a tunnel switches to your certificates**

Plans change: an Owner creates a token for automatic certificate setup on a Claude Enterprise MCP tunnel, and then the team decides to supply its own CA or its own server certificate. Certificate setup now waits for two tasks. The token gets revoked, and the CAs listed under **Certificates** on the tunnel's page get checked, because revoking doesn't remove a CA that the token added. Only after both tasks do you set up your certificates. The credential in question is the setup token.